Steps 7 and 8 of the DCF process in the valuation reference of Anthropic's initiating-coverage skill discount free cash flow (FCF) and terminal value at the weighted average cost of capital (WACC) to get present value (PV), then move from enterprise value to a share price:

```
PV = Σ [FCFt / (1 + WACC)^t] + [Terminal Value / (1 + WACC)^n]

Enterprise Value = PV of Projected FCF + PV of Terminal Value
Less: Net Debt (Total Debt - Cash)
Plus: Non-operating Assets
Less: Minority Interest
Less: Preferred Stock
= Equity Value

Price Per Share = Equity Value / Diluted Shares Outstanding
```